Files belonging to sessions newer than your backup are at risk if you rename databases while self-hosted Claude Managed Agents is still running on Kubernetes. They can be lost before you have copied them. So shut everything down first, beginning with the dispatcher and the sandbox pods it manages, and following with the servers. Only then rename the current and restored databases, and finish with `ANALYZE;`. That four-part sequence is the database swap of the restore procedure.